`The requested model is not available from any serving location permitted for this request` is a rejection that the API can return to the Claude Code CLI on Microsoft Foundry. The fix is to switch to a deployment of an earlier model version. Make that change wherever the model was set or pinned. For a pinned model, that means updating a variable such as `ANTHROPIC_DEFAULT_OPUS_MODEL`, `ANTHROPIC_DEFAULT_SONNET_MODEL` or `ANTHROPIC_DEFAULT_HAIKU_MODEL`, each of which holds a deployment name.